**Unpack, script, repack: changing a .docx file**

Getting an edited Word file out of an existing one takes an unpack at the start and a pack at the end, with a Python script run in between:

```bash
python ooxml/scripts/unpack.py <office_file> <output_directory>
python ooxml/scripts/pack.py <input_directory> <office_file>
```

The script in the middle uses the Document library, a Python library for OOXML manipulation, and all of it follows a complete reading of the `ooxml.md` reference. This sequence is how the docx skill in Anthropic's claude-agent-sdk-demos repository has Claude edit an existing document.